Videos can be listed, added and deleted for either a playlist or a channel in the Zoom Video Management API, using GET, POST and DELETE respectively. For a playlist the operations are `ListPlaylistVideos`, `AddPlaylistVideos` and `DeletePlaylistVideos`, at `/video_management/playlists/{playlistId}/videos`. The channel counterparts, as recorded in the partner-built Zoom plugin for Claude, are `ListChannelVideos`, `AddChannelVideos` and `DeleteChannelVideos`, which use `/video_management/channels/{channelId}/videos`.